# Tineo: A Shared Travel Itinerary Connected to Claude

Tineo is a travel-planning service that appears as a plugin in the Claude marketplace. Once a user connects it, Claude can review that person's trips, flights, hotels and activities, and it can add or update the details of an itinerary. A Tineo account is required for the connection.

The central object in Tineo is the shared itinerary, a single plan for a trip that several people can work on. According to Tineo's listing, the itinerary gathers six kinds of material in one place: flights, stays, transport, activities, tickets and travel documents. The user builds and updates it with friends and an AI assistant as plans take shape.

Tineo describes itself as an alternative to TripIt. Its claim is that it combines travel organization with three further things: conversational planning, travel search and collaboration. In the Claude plugin, conversational planning means that a traveler tells Claude what to add or change. Those changes update the Tineo itinerary only. They do not book, cancel or change reservations with travel providers, and they do not charge the user's card.

Apart from the Claude connection, Tineo has its own app, which is available on iOS, Android, MacOS, Windows and the web. The company's website is https://tineo.ai.